**Shared memory and note deletion in Chat (Claude Desktop on 3P)**

Memory sharing between projects is the default in Claude Desktop on third-party (3P) 20.10192.0 or later. In a Chat conversation inside a project, it lets Claude read the user's memory notes without changing them. In a conversation outside a project, it lets Claude read the projects' memory, again without changing it. Version 20.12914.0 or later adds deletion: when the user asks Claude to forget something, Claude can delete the note, provided it is a note that Claude can update.